A security analyst at a logistics firm is preparing a quarterly review and wants to know which cloud accounts colleagues have tied to the company's Anthropic organization while going through verification. Asking each team by email has produced a patchy spreadsheet.

The Compliance API activity feed, `GET /v1/compliance/activities`, keeps this record. Whenever an account is linked to the organization in the Verification Portal, the feed logs a `verification_portal_account_linked` activity. The `account_id` on each one names what was linked, and it takes one of three forms: an AWS account ID, a Google Cloud project number, or a user profile ID like "uprof_01HX...". The analyst can request only these events:

```bash
curl -g "https://api.anthropic.com/v1/compliance/activities?activity_types[]=verification_portal_account_linked" \
    -H 'anthropic-version: 2026-10-21' \
    -H "Authorization: Bearer $ANTHROPIC_COMPLIANCE_API_KEY"
```

Results are paginated, so the analyst keeps paging until `has_more` is `false`.